Holding both kinds of Claude Compliance API credential in one shell calls for two variables, so that neither value replaces the other. A Compliance Access Key from claude.ai goes where the official cURL examples look for it:

```bash
export ANTHROPIC_COMPLIANCE_ACCESS_KEY=sk-ant-api01-...
```

An Admin API key from the Claude Console gets a variable of its own:

```bash
export ANTHROPIC_ADMIN_KEY=sk-ant-admin01-...
```

To run an Activity Feed example with the Console key, replace `$ANTHROPIC_COMPLIANCE_ACCESS_KEY` with `$ANTHROPIC_ADMIN_KEY`.